**Why is Anthropic's computer use sample packaged with Docker, and can I still watch it work?**

*Experienced with containers, just want the reasoning.*

Security and isolation are the reasons. The computer use reference implementation runs the entire computing environment inside a Docker container: the virtual display, the desktop environment, the Linux applications, the tool implementations and the agent loop that relays actions and results. Computer use requires a sandboxed environment where Claude can safely interact with applications and the web, and the container is how the reference implementation provides one. You aren't locked out, because the container has port mappings for viewing the environment and interacting with it.